**Who decides the `Filename` on a Managed Agents session file, and should my Go code use it as the local path?**

The agent picked it, or whoever uploaded the file did. Since the code doing the saving had no say in that name, build the local path from the file ID instead. With the Anthropic Go SDK, make a directory such as `session_files/<session ID>` and write each file there under `f.ID`. The filename still has a use: print it next to the ID, quoted with `%q`, so a reader can match each saved file to its original name. Below, `f` is a listed file and `data` holds its downloaded bytes.

```go
outDir := filepath.Join("session_files", session.ID)
if err := os.MkdirAll(outDir, 0o755); err != nil {
    panic(err)
}
if err := os.WriteFile(filepath.Join(outDir, f.ID), data, 0o644); err != nil {
    panic(err)
}
fmt.Printf("%s %q\n", f.ID, f.Filename)
```